Airwallex, Pipe, Flutterwave and Alloy are fintech companies that share a compliance vendor. Like banks, they need to onboard new customers efficiently without weakening compliance, and they need customer due diligence (the vetting of the businesses and individuals they take on) to keep pace with growth. The company that serves them by scaling this due diligence work with AI is Parcha, the subject of an Anthropic customer case study.